A controller's assistant needs to collect the finished list of ledger discrepancies each morning. She asks where the file lands, and her manager adds a second question: which part of the agent is allowed to create files at all?

Both answers point to the `resolver` in the GL Reconciler managed-agent template from Anthropic's anthropics/financial-services repository. The `resolver` is the Write-holder, the tier that is given write tools. It has `Read`, `Write` and `Edit`, and it has no connectors. It writes the exception report to `./out/`, which is where the assistant should look. The `resolver` never opens an outsider file such as a counterparty or custodian statement. Those documents may carry adversarial instructions, and the template is structured so that a payload in one of them cannot reach a write tool.